Sofia, a DevOps engineer, works across several Linux machines and has written a small wrapper script that checks for bubblewrap before launching Claude Code. She built it because she never wants a session in which Claude's shell commands quietly run without the Bash sandbox.

Claude Code has a setting that covers this. By default, when the sandbox fails its startup check, for example because bubblewrap is missing, Claude's commands simply run unsandboxed. Setting `sandbox.failIfUnavailable` to `true` changes the outcome: Claude Code refuses to start. She adds it to `~/.claude/settings.json`:

```json
{
  "sandbox": {
    "enabled": true,
    "failIfUnavailable": true
  }
}
```

The setting concerns a failed startup check. Excluded commands and unsandboxed retries are handled by separate settings, `sandbox.excludedCommands` and `sandbox.allowUnsandboxedCommands`.